`"dontAsk"` and `"auto"` are two values of `PermissionMode`, the `Literal` type that controls tool execution in the Python Agent SDK. Under `"dontAsk"`, a tool call that would otherwise raise a permission prompt is denied. Under `"auto"`, a model classifier reviews actions such as shell commands and network requests.

```python
"dontAsk",  # Deny calls that would otherwise prompt
"auto",  # A model classifier reviews actions such as shell commands and network requests
```

The name `"dontAsk"` does not mean approval: the calls it stops asking about are refused.